The WeInc connector, which makes and publishes websites from a Claude chat, gives Claude 18 tools. Its Claude marketplace listing names them in this order: `add_item`, `browse_styles`, `check_domain`, `contact_button`, `create_website`, `edit_website`, `import_page`, `add_booking`, `connect_domain`, `my_websites`, `publish_website`, `read_website`, `request_change`, `search_check`, `site_qr`, `start_website`, `website_details` and `website_enquiries`.